A product designer building her first iPhone app has a rough prototype from one prompt and wants to know how to split the remaining work so that several parts move forward at once. Kostiantyn Vlasenko's method for Respiro, his iOS stress management app, is one worked example, described in Anthropic's May 1, 2026 profile.

Vlasenko started with research. He used Claude to learn how agent systems work and which Apple APIs could feed his stress-detection logic. Next he had Claude help build a multi-agent architecture, a setup in which several AI agents each take a specialist role. The roles included a TCA architect agent, a Swift developer agent, a Metal specialist and a code reviewer, among others. All of them ran in parallel across different modules of the app, and Vlasenko orchestrated them himself.